The summary numbers for a translator's glossary skill look healthy, yet he suspects the averages are covering something up. One check seems to pass no matter what, and one test swings widely between runs.

That suspicion is what the analyst pass addresses in the skill-creator skill from Anthropic's claude-plugins-official repository. After aggregation and before the viewer launches, Claude is told to read the benchmark data and surface patterns the aggregate stats might hide. The skill names examples:

- assertions that always pass regardless of skill, called non-discriminating
- high-variance evals, which are possibly flaky
- time/token tradeoffs

The translator's two worries match the first two items. The "Analyzing Benchmark Results" section of `agents/analyzer.md` describes what to look for, and analyst observations appear in the viewer's "Benchmark" tab.